**`evaluated_permission` doesn't change after you approve a call**

`evaluated_permission` keeps showing `ask` on a Claude Managed Agents custom tool call that your client already approved. After reconnecting to a paused session, the value alone therefore can't tell you whether approval is still needed. Look through the session's events for your own `user.tool_confirmation`. If it's there, send only the `user.custom_tool_result` for that call. In `events.list()`, a confirmation counts only if it has a `processed_at`.